Halfway through tidying a warehouse inventory file, an agent on Claude Managed Agents goes quiet. The Java app shows that a tool call was announced, with no result after it, and the developer suspects a hang.

The call may be waiting for a decision. A Managed Agents tool call pauses for the client in two cases: its permission is `always_ask`, or its permission is `auto` and no determination was reached. The client answers by sending the session a user tool confirmation event, which names the call and allows or denies it. In the Anthropic Java SDK, with `call` as the typed tool-use event from the stream:

```java
client.beta().sessions().events().send(session.id(), EventSendParams.builder()
    .addEvent(BetaManagedAgentsUserToolConfirmationEventParams.builder()
        .toolUseId(call.id())
        .result(BetaManagedAgentsUserToolConfirmationEventParams.Result.ALLOW)
        .build())
    .build());
```

An inventory app whose tools use either permission setting therefore needs code in its stream loop that sends this answer, with `Result.DENY` for calls it refuses.